Mei inherited an MCP server with dozens of tools and wrote a loop that reconnects for each one to see which have a user interface. The MCP Inspector CLI does the survey in one run. Combining `--method tools/list` with `--app-info` probes every tool for an MCP App UI over a single connection:

```bash
mcp-inspector --cli node build/index.js --method tools/list --app-info | jq -c 'select(.hasApp)'
```

The output is NDJSON, meaning one JSON line per tool, and the `jq` filter keeps the lines where `hasApp` is true. Mei should write her parser for that shape, since `tools/list --app-info` emits NDJSON whatever `--format` says. `--format json` reshapes only the single-tool output of `tools/call --app-info`.